**Q: My understanding is that the AWS credentials in a Claude Security scan job die when the job finishes, so the duration setting hardly matters. Have I got that right?**

That's mistaken in both directions. When the Claude Security plugin's GitHub Action runs on Amazon Bedrock, the job's temporary AWS credentials remain valid for the full `role-duration-seconds`, the input on the `aws-actions/configure-aws-credentials@v4` step, even if the job ends sooner. A scan that runs longer than that value fails. So if you change the job's `timeout-minutes`, match `role-duration-seconds` to it, and make sure the IAM role's maximum session duration stays at least that long.